**Subscribing to external key and external storage events**

An organization that wants deliveries for `external_key.failed`, `external_key.recovered` or `external_storage.failed` can list those values on a Claude API organization webhook endpoint. They are three of the seven allowed event types.

```json
{"enabled_events": ["external_key.failed", "external_key.recovered", "external_storage.failed"]}
```

The field holding them is `enabled_events`, and an update overwrites the full set with the list supplied. The feature is in beta: send `anthropic-beta: webhooks-2026-10-07`, expect `404` until Anthropic enables the organization, and note that organizations with HIPAA readiness enabled have no access.